If Claude begins answering before a person has finished talking, the person only needs to resume speaking, and Claude stops its reply to listen. Ordinary pauses in the middle of a thought are not meant to trigger such an interruption, so there is no reason to hurry. Both behaviors belong to hands-free mode, the continuously listening default in Claude's beta voice mode, which suits quiet surroundings best.